A QA lead runs several Claude Code mods that each show information above the prompt. He adds his own, a detailed test summary with many elements, and its row fails to appear next to the others.

Crowding is one cause to check. The area above the prompt is the band, and although each mod has its own row there, the rows share one tree's limits. A row can therefore be left out because of the combined size of what all the mods draw.

To confirm, he starts Claude Code with `claude --debug` to write a debug log and searches it for `past the limits of the band`. If the phrase is there, the total has to shrink. He can make his summary draw a smaller tree, or he can ask the authors of the other mods to make theirs smaller.